**The proxy won't start after adding a Google secret**

A developer at a media company points Claude Code's self-hosted Agent Proxy at a token in Google Cloud Secret Manager, restarts it, and finds that it no longer comes up. His entry in the proxy's secrets file ends at the secret's name.

The `material` field, which names where a value comes from, needs the full form `gcp-secretmanager:projects/<project>/secrets/<secret>/versions/<version>`. The version is a number or an alias such as `latest`, and the proxy doesn't start when it's omitted.

```yaml
example-api-token:
  material: gcp-secretmanager:projects/my-project/secrets/example-api-token/versions/latest
  allowed_hosts: [api.example.com]
```

He should check the network as well. The proxy needs outbound 443 to `secretmanager.googleapis.com`, which works through Private Google Access.